**Q: Setting up ops for Claude on `bedrock-mantle`. Would a week of logs be enough, and whose data rules apply?**

A week falls short of the recommendation. Anthropic advises holding activity logs for Claude in Amazon Bedrock on a rolling basis of at least 30 days. That history helps you understand usage patterns and investigate potential issues. The service emits its logs to two AWS destinations, CloudWatch and CloudTrail.

As for the rules, Amazon Bedrock governs data handling for Claude in Amazon Bedrock. The details are in the AWS documentation under "Data protection in Amazon Bedrock", so that is the reference to read for how your requests are handled.